**Design note: adding an AI diligence block to a report template**

*Purpose.* An AI diligence statement records how an AI tool such as Claude contributed to a deliverable and who is accountable for the outcome. Organizations building a culture of diligence should make these statements part of templates and workflows, not something added as an afterthought. A report template is a natural place for one.

*Decision: fixed structure, blank content.* The block offers fields to complete and no ready-made paragraph:

```
AI tool used:
What AI did:
What I reviewed:
What I changed:
Who is responsible:
```

A consistent structure can be reused from project to project, but the content must be specific to each one. Prewritten wording would invite copying, and a copy-pasted generic statement that fails to describe the real process is worth very little.

*Decision: neutral framing.* The block is presented as a description of method. Policies that regard AI use as inherently suspect should be avoided, because responsible use requires honesty. Where honesty is penalized, responsibility does not follow.

*Decision: leaders go first.* Managers complete the block on their own deliverables, which shows staff that disclosing AI use is ordinary professional practice and no confession of weakness. Team leads share how AI helped them draft a document and which parts they altered in review, giving others a concrete example to work from.

*Decision: recognize good entries.* A thorough disclosure earns the same appreciation that a thorough methods section earns in research.